**Message Batches API: mixing request types in one batch**

The Message Batches API, which processes Messages requests asynchronously, accepts different kinds of requests in the same batch. The Claude Cookbook tutorial published October 8, 2024 submitted a simple question, an image analysis, a request with a system prompt and a multi-turn conversation together, and all four came back with status `succeeded`. Each request has its own `params`. Two of the four appear below, sent with the Anthropic Python SDK's beta namespace.

```python
import anthropic

client = anthropic.Anthropic()
MODEL_NAME = "claude-sonnet-5-5"

batch_requests = [
    {
        "custom_id": "simple-question",
        "params": {
            "model": MODEL_NAME,
            "max_tokens": 1024,
            "messages": [{"role": "user", "content": "What is quantum computing?"}],
        },
    },
    {
        "custom_id": "system-prompt",
        "params": {
            "model": MODEL_NAME,
            "max_tokens": 1024,
            "system": "You are a helpful science teacher.",
            "messages": [{"role": "user", "content": "Explain gravity to a 5-year-old."}],
        },
    },
]
response = client.beta.messages.batches.create(requests=batch_requests)
```